"Tell me exactly what it asks for, and I'll allow only that," replies the Google Workspace administrator to a developer whose construction-site report summarizer runs on Claude Models on Google Cloud (Anthropic managed). Google is blocking the developer from the Claude Console, which it treats as a third-party app.

The option that matches is **Specific Google data**, chosen at the **Access to Google data** step when allowing the app in the Google Admin console. The Claude Console requests three Google scopes and no others:

```text
openid
email
https://www.googleapis.com/auth/claude.api
```

The `email` scope is also written `https://www.googleapis.com/auth/userinfo.email`; both spellings mean the same scope. All three must be specified, because under this option the app can request only the scopes the administrator lists. After **Continue** and **Finish**, the change can take up to 24 hours to take effect.